The Claude Android app is distributed through Google Play. Anthropic's July 16, 2024 announcement gave one instruction for getting started: download the app on Google Play. The same announcement said that the app is free, that it is accessible with all plans including Pro and Team, and that it works just like Claude on iOS and the web.